The `permissions` object in Claude Code settings is the parent of every `permissions.*` key. Keys that nest under it include:

- `allow`, `ask` and `deny`, the three rule arrays
- `additionalDirectories`
- `blockReadsOutsideWorkingDirectories`
- `blockWritesOutsideWorkingDirectories`
- `defaultMode`
- `denyInsteadOfPrompting`
- `disableBypassPermissionsMode`
- `disableAutoMode`

A dotted name such as `permissions.allow` therefore means the `allow` key written inside the `permissions` object.